To have Claude discover papers that a researcher does not yet own, instead of working only with an existing collection, Claude needs access to a research database. In the literature review workflow taught by Claude Academy, that access comes from connecting PubMed to Claude. The step is listed as required, not optional, because it opens the whole PubMed database to Claude's searches, and the workflow's reading guide is built from what those searches find.